**Q: My work leans on stuff on my own machine, like a local database and an API behind our VPN. Should I skip Claude Code projects entirely?**

That depends on how much of the work needs your machine. Threads in a Claude Code project (public beta on Pro, Max, Ultra, Team, and Enterprise plans) are cloud sessions unless you let Claude run one on your computer.

- **Every task needs your machine**, for a local database, a device emulator, or an API behind your VPN: use a local session instead, or agent view to run several at once.
- **The work only needs local files**: upload them to the project.
- **An occasional task needs a local database or tool**: stay in the project and ask Claude to run that task's thread on your computer.